**Decision Guide: Telling `ant` Where a Request Goes and Who Sends It**

Four questions settle which global flags an `ant` CLI command needs for routing and identity.

**Are you calling Claude Models on Google Cloud (Anthropic managed)?** Then use the dedicated flag family in place of `--workspace-id` and `--base-url`:

- `--google-cloud-project`
- `--google-cloud-workspace-id`
- `--google-cloud-location`
- `--google-cloud-base-url`

**Is your API key scoped to the organization?** Outside the Google Cloud case, name the workspace with the global `--workspace-id` flag. The ID has the form `wrkspc_...`, and `ant` sends it as the `anthropic-workspace-id` header. Setting `ANTHROPIC_WORKSPACE_ID` has the same effect.

```bash
ant models list --workspace-id wrkspc_... --format jsonl
```

One exception applies: Admin API commands define a `--workspace-id` of their own, and there it identifies the workspace that the command manages.

**Does the request need a different address?** The global `--base-url` flag overrides the API base URL.

**Should this command run under a particular named profile?** Pass `--profile` with the profile's name. In the latest version of `ant`, the profile takes precedence over both `ANTHROPIC_API_KEY` and `ANTHROPIC_AUTH_TOKEN`, so a key exported earlier in the shell doesn't displace it. That precedence is tied to the latest version, so confirm which version is installed before depending on it.

After choosing, add `--debug` to one trial command. It prints the full HTTP request and response to stderr, which lets you compare what was sent with what you intended.

```bash
ant models list --workspace-id wrkspc_... --format jsonl --debug
```